**`StorefrontBackend` methods**

`StorefrontBackend`, in `shopping_agent/backend.py` of anthropics/commerce-agents, is the abstract class that a shopping agent deployment implements. It declares 11 abstract methods in six groups:

| Group | Abstract methods |
|---|---|
| catalog | 2 |
| cart | 4 |
| preferences | 1 |
| orders | 2 |
| policies | 1 |
| fulfillment | 1 |

Three further methods come with defaults: `get_account_context`, `get_disclosure` and `checkout_handoff`.